**The setup wizard on the Foundry direct path**

`/claude-for-msft-365-install:setup` provisions no cloud resources when Claude for M365 uses the Foundry direct path, in which the Office add-in calls the organization's Microsoft Foundry resource directly. The wizard captures two values, `azure_resource_name` and `azure_api_key`, and then generates the add-in manifest. Keyless sign-in, where each user's Microsoft Entra ID token authenticates the call in place of the resource API key, requires the admin to add further parameters to the generated manifest.